**Does the MCP release calendar change SDK tier rules?**

Maintainers of Model Context Protocol (MCP) SDKs keep the same procedures for tier assignment, and support for experimental features or extensions is still not mandatory for tier coverage. An individual SDK delay neither postpones specification publication nor automatically changes that SDK's tier. What maintainers gain is an explicit statement of what is expected and when, through the SDK beta and stable milestones set out in SEP-3398 (Release Cycle Updates), accepted 2026-10-14.